Sprint planning at a dating profile coach includes a ticket: react automatically when Anthropic limits one of the app's users, and again when the limit lifts. The developer has to decide what can ship now.

Organization webhooks (beta on the Claude API) define two events about enforcement actions, which are restrictions or bans on user profiles:

- `user_profile.enforcement_action_opened` is triggered when Anthropic opens an enforcement action on a profile.
- `user_profile.enforcement_action_resolved` is triggered when an action ends, either because Anthropic resolves it or because its `expires_at` time passes.

Delivery of both isn't live: Anthropic doesn't send them. The developer can still register an endpoint for them and build the handler from the documented event format. Nothing in the app should depend on their arrival, and silence at the endpoint says nothing about whether a user is restricted. The profile itself shows its open actions.